Eight Claude models on Microsoft Foundry offer both hosting options, hosted on Azure and hosted on Anthropic. Their default deployment names are:

- Claude Opus 5.5: `claude-opus-5-5`
- Claude Opus 5: `claude-opus-5`
- Claude Opus 4.8: `claude-opus-4-8`
- Claude Sonnet 5.6: `claude-sonnet-5-6`
- Claude Sonnet 5.5: `claude-sonnet-5-5`
- Claude Sonnet 5: `claude-sonnet-5`
- Claude Haiku 5.5: `claude-haiku-5-5`
- Claude Haiku 4.5: `claude-haiku-4-5`

You pick the hosting option when you configure the deployment.